Two engineers at a drone surveying firm disagree about whether Claude Sonnet 5.6 "on Bedrock" can keep chatting while a terrain map is stitched together. One says yes and the other says no, because they are looking at different platforms.

The feature in question is async tools on the Messages API, which leave a slow call open through a `tool_result` block with `status: "running"`. Amazon Bedrock and Amazon Bedrock (bedrock-runtime) list different models for it. Only bedrock-runtime has Claude Fable 5.2, Claude Mythos 5.2, Claude Opus 5.6 and Claude Sonnet 5.6. Only Amazon Bedrock has Claude Mythos 5.

For Claude Sonnet 5.6, the choice between those two is therefore bedrock-runtime, where async tools work through InvokeModel only (not Converse) and aren't available in AWS GovCloud. A team set on Claude Mythos 5 would go the other way and use Amazon Bedrock.